**One retry procedure for both platforms?**

*Our team tests self-hosted Claude Managed Agents backups on Kubernetes and on Docker Compose. For failed test loads, I was going to write "fix it and rerun" for both. Accurate?*

That wording fits Docker Compose only. The Compose command opens with `DROP DATABASE IF EXISTS ${POSTGRES_DB}_restored` and then recreates the database, so once the cause is fixed, you run the same command again.

Kubernetes has no such built-in reset. After fixing the cause, drop the second database by hand:

```sql
DROP DATABASE <database>_restored;
```

Then repeat two steps: create it again with `CREATE DATABASE <database>_restored OWNER <role>;` as a database administrator on the `postgres` database, and rerun the `age` and `pg_restore` load.